Who received a Plugin share is recorded in one of three shapes. A share with everyone in the organization has the target `{"type": "organization"}`. A share with an RBAC Group has target type `rbac_group` and includes `rbac_group_id`. A share with a single person has target type `organization_member` and includes that member's `user_id`. This `target` sits beside `plugin_id`, `granted_at` and a `type` fixed at `plugin_share` in a `BetaPluginShare`, the item that fills the `data` array of List Plugin Shares in the Claude Enterprise-only Plugins API of the Claude API.